**Can QuickDesign add ads to a Meta campaign I already have, or does it always start a fresh one?**

It can publish into an existing campaign, and optionally into a specific ad set. Look up the ids with the QuickDesign CLI first, then pass them to the publish command:

```bash
quickdesign meta campaigns --account act_X --human
quickdesign meta adsets --campaign <campaignId> --human
quickdesign meta publish … --campaign-id <id> [--adset-id <id>] …
```

`quickdesign meta campaigns` lists the campaigns for an ad account, and `quickdesign meta adsets` lists the ad sets for the campaign you name. `--campaign-id` points `quickdesign meta publish` at the existing campaign. The square brackets mark `--adset-id` as optional, for when you also want to target an existing ad set.